**Checking what comes in the box**

The operations lead at a small trade magazine has been asked whether the Claude add-on for their beehiiv publication is worth setting up. Before answering, he wants a list of what it contains.

In the Claude marketplace, the Beehiiv plugin's "What's included" list names six items:

- `audit-website` runs a read-only, scored audit of a beehiiv website.
- `automation-dropoff` finds where subscribers disengage from or leave an automation.
- `brand-newsletter` matches the post theme, post template theme and footer to the brand.
- `build-segment` turns an audience description into a subscriber segment.
- `design-website` gives the website a distinctive look.
- `draft-post` writes a new post draft in the publication's voice.

He can compare these six with the magazine's regular jobs. If they fit, the "Add to Claude" link on the same listing is the way to add the plugin.